# Briefing: Sharing a Roadmap With Leadership or Customers

**Subject.** What the roadmap-update skill in Anthropic's Product Management plugin produces, and how it prepares that output for an audience.

**Format.** The skill regards Now/Next/Later, which groups work by time horizon, as the simplest and often most effective roadmap format, fitting most teams most of the time. It singles the format out for communicating externally or to leadership, and its stated reason is that the format avoids false precision on dates.

**Contents of the summary.** A reader first meets a status overview: how many items are in progress, how many were completed this period, and how many are at risk. The roadmap items follow. Each one carries its name with a one-line description, a status indicator (on track, at risk, blocked, completed or not started), a target timeframe or date, an owner and key dependencies. Grouping is by timeframe or quarter, depending on format, or by theme or goal when the user prefers that. A risks and dependencies part details blocked and at-risk items, cross-team dependencies and their status, and items approaching hard deadlines. If an existing roadmap was updated, a final part summarizes what changed: items added, removed or reprioritized, timeline shifts and status changes.

**After the summary.** The skill instructs Claude to make up to three offers:

- Reformat the roadmap for a specific audience, as an executive summary, engineering detail or a customer-facing version.
- Draft communication about the roadmap changes.
- Update ticket statuses, provided a project management tool is connected.